**Q: Our teams use React, Vue, Angular and Next.js. What framework-specific trouble should each expect with Zoom's UI Toolkit?**

The ui-toolkit skill of the Zoom plugin in Anthropic's knowledge-work-plugins repository names different trouble spots for each framework using the Zoom Video SDK UI Toolkit. React's are SSR, hydration and cleanup. Vue's are reactivity and lifecycle. Angular teams should look at module imports and AOT, and Next.js teams at App Router and basePath. On basePath the skill gives a concrete rule: when a Next.js app is deployed under a subpath, fetch API routes with the full path.

```typescript
fetch('/your-app-path/api/token', { ... })
```

If an API call returns HTML instead of JSON, the skill says to check basePath in the fetch URL.